Jonas updates the same budget workbook every morning with Claude for Excel. After an IT change, new files no longer bring the Claude pane back when he reopens them, and he launches it by hand each time.

His admin added the `auto_open.default_on` slug to the `disabled_features` configuration key of the Claude for M365 add-ins. With it, Claude for Excel, PowerPoint, and Word stop marking files to reopen Claude automatically. Only the default changes, so Jonas can restore the behavior under **Auto-open Claude** in the add-in's settings. **In files where you've opened Claude** turns it back on for his own files, and **In this file** turns it on for one file, such as the budget workbook.

A colleague noticed no change at all. She had already made a choice with **In files where you've opened Claude**, and that choice stays in force on her device.